**Am I correct that exome data in nf-core/sarek needs a targets file as well as the exome flag?**

Correct. Whole-exome sequencing (WES) mode is switched on with `--wes`, which defaults to false, and it requires `--intervals`, a parameter that points to a BED file of the targeted regions. The sarek 3.7.1 reference in Anthropic's Bio-Research plugin shows the two together:

```bash
nextflow run nf-core/sarek -r 3.7.1 -profile docker \
    --input samplesheet.csv --outdir results --genome GRCh38 \
    --wes --intervals /path/to/targets.bed \
    --tools haplotypecaller,snpeff
```

Replace `/path/to/targets.bed` with the location of your own BED file, since `--intervals` has no default value.